For convenience, a developer at a sports-statistics site wrote a launcher that copies its whole environment into each agent container. In the spawn-script setup of Claude Managed Agents (beta), that shortcut hands over too much. The poller, `ant beta:worker poll --on-work`, gives the script `ANTHROPIC_ENVIRONMENT_KEY`, which opens every session in the environment, and an agent's commands can read the worker's environment variables.

Anthropic's example script names exactly what enters the sandbox:

```bash
exec docker run --rm \
  -e ANTHROPIC_SESSION_ID -e ANTHROPIC_WORK_ID \
  -e ANTHROPIC_ENVIRONMENT_ID -e ANTHROPIC_BASE_URL \
  -e ANTHROPIC_WORK_SECRET \
  -v "/host/outputs/$ANTHROPIC_SESSION_ID":/workspace \
  your-image
```

The environment key never leaves the host. Inside, the worker authenticates with `ANTHROPIC_WORK_SECRET`, the per-session secret from the claimed work item. Any launcher that takes the place of `docker run` must pass those five variables and no more of the script's environment.